**For an AWS bucket in `anthropic_beta_external_storage`, I believe the bucket name goes in bare, with no `s3://` prefix. Correct? And what else does the `aws` block need?**

Correct, leave off `s3://`. In the Anthropic Terraform provider, `provider_config.aws` takes three fields. `account_id` is the 12-digit ID of the AWS account that owns the bucket. `bucket_name` must be 3 to 63 lower-case letters, digits and hyphens, beginning and ending with a letter or digit. `region` is the bucket's AWS region, and activating the storage fails if Anthropic can't use buckets in that region. With sample values:

```terraform
resource "anthropic_beta_external_storage" "example_beta_external_storage" {
  provider_config = {
    aws = {
      account_id  = "111122223333"
      bucket_name = "acme-safety-retention"
      region      = "us-east-1"
    }
  }
}
```